# Streamable HTTP and stdio Compared (MCP TypeScript SDK v1)

According to the Node/TypeScript guide in the mcp-builder skill of Anthropic's anthropics/skills repository, v1 of the MCP TypeScript SDK (`@modelcontextprotocol/sdk`) supports two main transports, the mechanisms over which a server communicates with clients. The guide applies only to projects already on v1.

| | Streamable HTTP | stdio |
|---|---|---|
| Role | Recommended for remote servers | For local integrations |
| Suited to | Web services, remote access, multiple clients | Command-line tools, local development, subprocess integration |
| Class | `StreamableHTTPServerTransport` | `StdioServerTransport` |

## stdio

Setup is an import, a constructor call and a connection:

```typescript
import { StdioServerTransport } from "@modelcontextprotocol/sdk/server/stdio.js";

const transport = new StdioServerTransport();
await server.connect(transport);
```

## Streamable HTTP

The remote pattern runs inside an Express app that parses JSON and exposes a `POST /mcp` route:

```typescript
import { StreamableHTTPServerTransport } from "@modelcontextprotocol/sdk/server/streamableHttp.js";
import express from "express";

const app = express();
app.use(express.json());

app.post('/mcp', async (req, res) => {
  const transport = new StreamableHTTPServerTransport({
    sessionIdGenerator: undefined,
    enableJsonResponse: true
  });

  res.on('close', () => transport.close());

  await server.connect(transport);
  await transport.handleRequest(req, res, req.body);
});

app.listen(3000);
```

## Where the two differ

Both patterns call `server.connect(transport)`, but at different moments. The stdio example builds its transport and connects once. The HTTP example constructs a fresh transport inside the route for every request, which the guide describes as stateless and as preventing request ID collisions. That handler first arranges for the transport to close when the response emits `close`, then connects the server, and finally passes the request, response and parsed body to `handleRequest`.